# Can a Person Without a Company Use the Claude API? A Decision Guide

The Claude API is the interface through which a developer's own code works with Anthropic's Claude models. Someone thinking about using it for a personal project usually has two questions: whether individual use is allowed, and which terms govern it.

**Is individual use allowed?** Yes. Anthropic welcomes individuals and hobbyists on the Claude API, so you do not need to represent a company in order to use it.

**Which terms apply?** Anthropic's Commercial Terms of Service apply to use of the Claude API. That holds for a person acting alone and for a person acting on behalf of a company.

| Who is using the Claude API | Terms that govern the use |
|---|---|
| A hobbyist building something for fun | Commercial Terms of Service |
| An individual working on a personal project | Commercial Terms of Service |
| A person representing a company | Commercial Terms of Service |

The right-hand column is the same in every row, because the user's status as an individual or a company representative does not change which terms cover the Claude API.

**How to decide**

1. If your only doubt is that you have no business behind you, that doubt is settled: hobbyists and individuals may use the Claude API.
2. Read Anthropic's Commercial Terms of Service before you start, since your use of the Claude API will be subject to them.
3. Do not take the word "Commercial" to mean that the terms cover businesses only. A hobby project that calls the Claude API falls under them as well.